# Timeline: selected Claude Code changes from 2.1.160 to 2.1.165

This timeline follows Claude Code, Anthropic's agentic coding tool, through five changelog entries, oldest first.

**2.1.160.** Claude Code began prompting before it writes to the shell startup files `.zshenv`, `.zlogin` and `.bash_login`, or to `~/.config/git/`. Without a prompt, writes to these locations could lead to unintended command execution.

**2.1.161.** Telemetry gained custom labels: values from `OTEL_RESOURCE_ATTRIBUTES` were included on metric datapoints, which allows usage metrics to be broken down by dimensions like team or repo. Linux users in fullscreen mode saw the clipboard switch to `wl-copy`, `xclip` or `xsel` when available, with text copied both to the clipboard and to the PRIMARY selection used for middle-click paste. The `/mcp` screen started collapsing claude.ai connectors that the user had never signed in to behind a row labeled "Show unused connectors".

**2.1.162.** The Windsurf editor had rebranded, and Claude Code followed by renaming it Devin Desktop in three places: the `/ide` menu, `/terminal-setup` and `/scroll-speed`.

**2.1.163.** Two managed settings arrived, `requiredMinimumVersion` and `requiredMaximumVersion`. A copy of Claude Code whose version lies below the minimum or above the maximum refuses to start, and it points the user to an approved version.

**2.1.165.** The entry lists only "Bug fixes and reliability improvements".